A freelancer is quoting a fixed price to a small publisher for a tool that reads entire manuscripts and flags continuity errors. His spreadsheet holds token counts measured last season on Claude Haiku 4.5, and he intends to reuse them for Claude Haiku 5.5.

Those figures would mislead him. The same text produces approximately 30 percent more tokens on Claude Haiku 5.5 than on Claude Haiku 4.5, with the exact increase depending on content, so a cost estimate built on the older counts needs recomputing. Both inputs change: the counts and the prices.

For the counts, use Claude Platform's token counting on the real prompts with `model` set to `claude-haiku-5-5`. For the prices, apply Claude Haiku 5.5's own, including its higher prices for long prompts. Whole manuscripts make lengthy prompts, so he should check long context pricing before sending the quote.